**Worked example: a Dunmore consent reaches the closing checklist**

This example traces a third-party consent through Mode 2 of the closing-checklist skill in Anthropic's claude-for-legal corporate-legal plugin. Mode 2 fires when an upstream skill reports something that must happen before closing. Its inputs are `diligence-issue-extraction` findings flagged for a closing action, change-of-control, anti-assignment and MFN items from `material-contract-schedule`, and `deal-team-summary` output.

Suppose diligence finds that Dunmore Holdings LLC must consent, with a replacement guaranty condition and 30-day notice. The skill's position is that whether a material contract needs consent depends on governing-law defaults and that contract's own anti-assignment clause, so Claude is told to research the rule for each contract instead of presuming one.

The finding travels as a handoff, a structured record. Five fields are required: `item`, `category`, `source`, `blocking` (true unless the agreement has a materiality qualifier) and `severity` (🔴, 🟠, 🟡 or 🟢, carried from upstream under the severity-floor rule in CLAUDE.md). The `category` here is third-party consents; the other choices are shareholder/board action, regulatory filing, release/termination, escrow/holdback and closing deliverable. The consent fields hold the detail:

```yaml
  counterparty: "Dunmore Holdings LLC"
  guarantor: "Buyer parent guaranty required"
  conditions: "replacement guaranty from buyer parent required before consent effective"
  notice_deadline: "30 days prior to closing"
```

Corporate action fields (`approval_body`, `approval_threshold`, `statutory_or_charter_source`) and timing fields (`estimated_time_to_complete`, `must_occur_before`) exist so the schema can describe every kind of pre-closing action.

On the checklist, the row must show consent, guarantor and notice together, not shrink to "Dunmore consent to change of control." If one handoff had supplied only `guarantor` and a later one `notice_deadline`, the two would merge into one row carrying both. A Dunmore release would get its own row, since duplicates are matched on counterparty plus action type, not on the freeform item name.